A developer at a game studio wrote a report that groups members of the studio's Anthropic organization by role. He handled the three labels he saw in testing, and the report broke when a fourth appeared.

The full set is larger. The Claude Compliance API's List organization users endpoint, `GET /v1/compliance/organizations/{org_uuid}/users`, returns an `organization_role` for each member, the user's built-in role, and it takes one of 11 values:

- `admin`
- `billing`
- `claude_code_user`
- `developer`
- `managed`
- `membership_admin`
- `owner`
- `parent_org_admin`
- `parent_org_owner`
- `primary_owner`
- `user`

His grouping logic needs a case for each one. Exact string comparison matters here, because `admin` also appears inside `membership_admin` and `parent_org_admin`, and `owner` inside two other values. Custom RBAC (role-based access control) roles are distinct from this field.